Passing efficiency gains on to clients is the effect of charging a flat fee instead of billing by the hour, as Anthropic's customer case study describes it for one software development company. That company, Headstart, can price this way because Claude speeds up its work. In one project it finished in two weeks a job the client's CTO had estimated at 4-8 months.